`temperature=`, `top_p=` and `top_k=` are unknown keyword arguments to the Messages methods of the `anthropic` Python SDK 1.x, so passing any of them raises `TypeError`. The affected methods are `messages.create()`, `messages.stream()` and `messages.parse()`, the three `beta.messages` methods of the same names, and `beta.messages.tool_runner()`. The removal concerns the Python signatures; Claude API version `2023-06-01` still has these sampling parameters, while `2026-10-21` rejects them on every model.

```python
# TypeError on anthropic 1.x
client.messages.parse(..., output_format=Order, temperature=0.2)
```